**Which field holds the data in each streamed delta?**

Beta Claude Messages API, `content_block_delta` events. I read `delta.text` and sometimes it isn't there.

**Answer:** The `text` field belongs to only one of six delta kinds. Check which kind the `delta` is before reading from it:

| Delta | Fields |
|---|---|
| `text_delta` | `text` |
| `input_json_delta` | `partial_json` |
| `citations_delta` | `citation` |
| `thinking_delta` | `thinking`, `estimated_tokens` |
| `compaction_delta` | `content`, `encrypted_content` |

The sixth kind is the signature delta (`BetaSignatureDelta`). On a `compaction_delta`, both `content` and `encrypted_content` are either a string or null, so your code has to accept a null in each. A text delta arrives in this shape:

```json
{"type": "content_block_delta", "index": 0, "delta": {"type": "text_delta", "text": "Hello"}}
```